**Helper scripts for secrets in the Enterprise Admin Console**

A helper script is how Claude Desktop 3P gets a secret when it is managed through the Enterprise Admin Console. Install the script on every device, in a folder that only administrators can change, and enter the script's full path in the console field that matches the secret's purpose. On Windows, choose a folder under `C:\Program Files` and include the drive letter in the path, as in this example:

```
C:\Program Files\Corp\cred-helper.cmd
```